**Why Circleback picked Claude: the criteria behind one vendor's decision**

Circleback, which builds software that turns meeting conversations into structured insights, evaluated several AI models and open-source alternatives before settling on Claude. Anthropic's case study on the company records what decided the matter. The points below are the Circleback team's own judgments.

*Writing quality.* The key differentiator was quality over efficiency. Co-founder Kevin Jacyna put it this way: "Claude's writing feels more human and is nicer to read."

*Instruction following.* The founders described Claude's instruction following as superior. According to the team, it supplied the precision their automated workflows required.

*Context and consistency.* The founders also pointed to Claude's large context windows, the amount of text a model can take in at once. They found that these windows, together with consistent performance, made Claude ideal for the product's core functionality.

*Fit with future plans.* Jacyna said, "We're excited to continue building an insanely good experience for larger teams where content is categorized and surfaced to the right people, at the right time." Circleback values what it calls Claude's nuanced understanding and reliable performance for that goal.

As for which models came out of the decision, Circleback had integrated two of them throughout its platform at the time of the case study: Claude Haiku 3.5 and Claude Sonnet 4, both powering its meeting intelligence.